**Security implications of SEP-1730**

SEP-1730, the Model Context Protocol (MCP) proposal created 2025-10-29 for tiering SDKs, stated three security points. Tier 1 SDKs, the fully supported tier, must address security issues within 7 days. SDKs in all tiers are encouraged to follow security best practices, which is worded as encouragement, unlike the mandatory Tier 1 deadline. Finally, the conformance tests that SDKs undergo include security validation. The proposal is now Final and stands as a historical record of the accepted design.